**Q: A colleague told me the barcode skill in the DevExpress Office & PDF File API plugin covers QR codes as well as retail formats like EAN and UPC. Did I hear that correctly?**

You did. The skill is called devexpress-office-file-api-barcode, and it is for building .NET applications with the DevExpress Barcode Generation API, which generates barcode images programmatically. The plugin's Claude marketplace listing says to use it when generating QR codes, Data Matrix, Code 128, EAN, UPC, PDF417, Aztec and GS1 barcodes. QR codes, EAN and UPC are all named explicitly, together with five other formats.